**After the planning phase I want Claude to stop seeing my `deploy` tool. Deleting it from `tools` is the clean way, right?**

No. With preserved thinking on the Claude API, replayed `thinking` blocks require the preceding request content to stay the same, and deleting an entry from the `tools` array causes the break `tool_set_changed`.

Leave the `deploy` definition where it is and withdraw the tool with a `tool_removal` block. Your harness should still be ready for a call to it: if the model invokes the withdrawn tool anyway, return an ordinary "not available" error instead of running it. `tool_removal` depends on mid-conversation `role: "system"` messages, which some models, such as Claude Sonnet 5, don't accept.